A site reliability engineer returns from lunch, sure that he has an alerting fix ready for review. He asks for a pull request and is told there's nothing to open one for. It turns out that he is still on last week's branch, whose commits all landed already.

The message `there is nothing here to open one for` comes from `/ship`, the Claude Code command that opens a pull request and has Claude review the change. It means that there are no uncommitted changes, and that every commit on the branch is already on the default branch, or that merging those commits would change nothing there.

He has two ways forward: make a change, or check out the branch that holds his work. Since his fix is on another branch, he checks that one out and runs `/ship` again with the same arguments.